The lessons Anthropic drew from its Claude SMB Tour, a run of workshops attended by more than 1,000 small business owners and operators, were written up by Lina Ochman, the company's Head of U.S. SMB. Her account, which also covers where the program goes next, carries the date September 10, 2026, and the title "What 1,000 small business owners taught us about AI."